To handle Claude Code's messages one by one as they arrive, a Python program loops with `async for` over an `AsyncIterator[Message]`. The Python Agent SDK function that returns this iterator is `query()`. Every argument must be named, because the declaration `async def query(*, prompt, options=None, transport=None)` opens with a bare `*`.

```python
import asyncio
from claude_agent_sdk import query


async def main():
    async for message in query(prompt="Create a Python web server"):
        print(message)


asyncio.run(main())
```